Claude Managed Agents is a suite of composable APIs for building and deploying cloud-hosted agents at scale. That description comes from Jess Yan, the product's product manager, in her claude.com article "Product development in the agentic era." Managed Agents was in beta when she wrote the article, and she says the most meaningful shifts in her own work happened once her team started developing it.